**Briefing for Support Managers: Your Part in a Claude Chatbot Project**

Engineers will write the Python, but several early decisions need someone who knows the customers.

*Defining success.* The criteria for a Claude support chatbot, and the detailed evaluations behind them, should be written together with the support team. Each needs a measurable benchmark and goal. Expect two lists. One judges how well Claude performs its tasks, with items such as response accuracy and topic adherence. The other judges business impact, with items such as deflection rate and customer satisfaction.

*Approving the role.* The prompt starts with a system prompt, a short text that tells Claude who it is in the conversation. The Acme Insurance example stores it in `config.py`:

```python
IDENTITY = """You are Eva, a friendly and knowledgeable AI assistant for Acme Insurance
Company. Your role is to warmly welcome customers and provide information on
Acme's insurance offerings, which include car insurance and electric car
insurance. You can also help customers get quotes for their insurance needs."""
```

Three sentences give Claude a name, a manner, an employer and three jobs: welcoming customers, explaining car and electric car insurance, and helping with quotes. You can tell whether your company's version describes the job truthfully.

*Reviewing the rest of the prompt.* Look for gaps and for rigidity. Claude needs sufficient direction and context to respond appropriately, along with room to handle a wide range of customer inquiries.

*Understanding the model choice.* Engineers are likely to begin with Claude Opus 5.6, the suggested first pick because it balances cost, accuracy and response time. Claude Opus 5.6 suits even the most complex support cases, where deep reasoning must carry across long, multistep conversations, so include your hardest ones in the evaluations.